**Claude Code Remote Control: one long-lived key or something better?**

Something better. Remote Control links the web interface to a Claude Code process on your local machine, and that connection relies on multiple credentials instead of a single one. Each credential is short-lived and narrowly scoped, limited to a specific purpose, and each expires independently of the others.

The aim is to limit the blast radius, meaning the extent of the damage, if any single credential is compromised. A leaked credential would cover only its own purpose and only until it expires. The session traffic itself travels through the Anthropic API over TLS.